SigV4 and API keys are the two authentication methods for requests to Claude Platform on AWS, and AWS provides that authentication layer. An integration built around OAuth must switch to one of them, because OAuth authentication isn't supported. A product that wants to offer signing in with Claude, which is in beta, can't set it up in a Claude Platform on AWS organization; its app belongs in an organization on the first-party Claude API.